**`evaluated_permission` and valid confirmations in Claude Managed Agents**

`evaluated_permission` is the field on a Claude Managed Agents tool-use event that records the outcome of the permission check: `"allow"`, `"ask"` or `"deny"`. It also determines whether the client may answer the call. A `user.tool_confirmation` event, which approves or rejects a paused call, is rejected with a 400 when the event it refers to has any value other than `"ask"`. That covers calls the server denied under the `auto` permission policy, where the server evaluates each call: the client cannot override those denials.